**Why an in-app Google sign-in expires after seven days**

A seven-day expiry applies to test users of Claude Desktop's in-app Google sign-in (version 19.28495.1 or later) for Claude Models on Google Cloud (Anthropic managed). This arises when the project set up for the service is not in the users' Google organization, so the administrator adds each person under **Test users** and uses the **External** type. A project that shares a Google organization with its users takes **Internal** instead. Both choices appear under **Audience** on that project's OAuth consent screen.